One reply from Claude Opus 5.6 in a tool loop can mix reasoning, a tool call and plain text, and each kind of block keeps its content in a different attribute. A console log should print the right attribute and skip thinking blocks with no text. With the Anthropic Python SDK, looping over `response.content` does this:

```python
for block in response.content:
    match block.type:
        case "thinking" if block.thinking:
            print(f"Thinking: {block.thinking}")
        case "tool_use":
            print(f"Tool call: {block.name}")
        case "text":
            print(block.text)
```

With `display` set to `"summarized"` in the request's `thinking` parameter, the first case surfaces interleaved thinking, which is Claude's reasoning between tool calls.